Need to know is the condition under which people working at Anthropic can see what a participant provided in a research interview. Workers who meet that condition can access the person's answers along with the related account data and metadata. For Anthropic Interviewer sessions completed on or after March 23, 2026, this is how internal access works for the information that Anthropic labels Study Participation Data.